Several accounting firms that subscribe to a bookkeeping-automation product have asked whether the vendor can extend them the arrangement in which encrypted copies of Claude prompts and responses are held in Cloud Storage buckets. The vendor's engineer, whose product runs on Google Cloud, starts working through the ordinary setup for a single company.

The arrangement is Enterprise Frontier Safeguards (EFS), currently in beta, and the engineer has picked the wrong procedure. The regular EFS setup on Google Cloud's Agent Platform is for a company using EFS itself, with buckets in its own Google Cloud project. A business that offers EFS to its own customers follows the Google Cloud setup steps for platforms instead.

The deciding question is who EFS is for. Because the vendor wants to offer it to the subscribing firms, the engineer sets the regular steps aside and plans the work from the platform steps.